**Fields of a cost item in `results`**

The `results` array inside each time bucket of a Get Cost Report response (`GET /v1/organizations/cost_report`, legacy Claude API) holds cost items. A cost item has eleven fields: `amount`, `context_window`, `cost_type`, `currency`, `description`, `inference_geo`, `model`, `service_tier`, `speed`, `token_type` and `workspace_id`. Only `amount` and `currency` are always strings; the other nine can be `null`, for example when the request doesn't group by that dimension. A bucket may contain several items when `group_by[]` is specified. New integrations should use `GET /v1/organizations/analytics/cost` instead of this endpoint.